**Who obtains the identity token?**

In some Workload Identity Federation setups for the Claude API, the identity token is already waiting in the runtime, in a projected file or at a local metadata endpoint. That describes AWS, Google Cloud and Kubernetes, the platform-native providers. In another setup, the workload's own code must send a request to a token endpoint, receive a JWT and hand it to the Anthropic SDK as the identity token. The provider that requires this request is Okta.